Icon search in Claude for M365 lets Claude look through Microsoft's icon library in PowerPoint, with a Claude account sign-in. The search words that Claude writes go through Anthropic's server at `pivot.claude.ai` to Microsoft's icon service, and the request to Microsoft does not include the user's account or email address. The add-in asks Claude for a single noun, such as "chart". It does not limit what Claude writes, so the words can reflect the conversation or the presentation. Third-party platform deployments do not have icon search.